**One removal from the terminal**

A research lab's sysadmin, Oskar, has a single graduating student to take out of the lab's Anthropic organization. He has a shell open, the student's User ID and an API key, and he does not want to write a program for one request.

One curl command to the Claude API's Remove User endpoint, a beta organization endpoint, does the work. With `USER_ID` and `ANTHROPIC_API_KEY` set as environment variables, he runs:

```bash
curl https://api.anthropic.com/v1/organizations/users/$USER_ID \
    -X DELETE \
    -H 'anthropic-version: 2026-10-21' \
    -H "Authorization: Bearer $ANTHROPIC_API_KEY"
```

The `-X DELETE` flag sets the HTTP method, and `$USER_ID` fills the `user_id` path parameter. The API key travels in the `Authorization` header as a Bearer token, meaning the word `Bearer` followed by the key. The `anthropic-version` header is optional on this endpoint.